An editor who wants to continue a project in Premiere Pro, DaVinci Resolve, or Final Cut Pro can have an editable timeline sent there after directing edits from Claude. Other output options are a shareable video link and an export of SRT subtitles. These publish and export features belong to Descript, the video and podcast editing plugin in the Claude marketplace.